**Untested items in the search report**

The report of a measured latency-optimization search for a Claude API workload lists what was never tested, however the search ended. It names three kinds of item: levers not tried, configurations not run (combinations of model, effort and thinking), and combinations not crossed (sets of changes switched on together). Each entry carries its expected size and the cost to test it.